**Q: Hi, I'm pretty new to Claude Code. I saw "Ultrareview could not launch" and have no idea where to start looking. Is that a bug?**

Start by reading the rest of the line. Claude Code prints `Ultrareview could not launch`, then a colon, and the text after that colon states why the launch failed. That reason is what you act on.

If the reason concerns your sign-in, your plan, or your provider, it relates to the Ultrareview requirements, so compare your setup against those. Be careful to match the wording exactly, since Claude Code has other Ultrareview messages: `Ultrareview did not start` is a separate command-line error, and `claude ultrareview` can also report `Error: Workspace not trusted`.